The `content` array of a `tool_result` for Claude's browser use tool can hold more than one type of block. A result for the `navigate` member can place a text block first and a `browser_state` block, which describes the tab, after it. A result for `read_page` is returned as text.

```json
"content": [
  { "type": "text", "text": "Navigated to https://example.com/docs" },
  {
    "type": "browser_state",
    "tabs": [
      {
        "tab_id": "tab-1",
        "title": "Documentation",
        "url": "https://example.com/docs",
        "active": true
      }
    ]
  }
]
```